**Q: I'm new to this. What does a reorder recommendation from the inventory planner in Anthropic's small-business plugin actually look like?**

The inventory-planner skill has every reorder line show its work. Its template lists the item and SKU, the 28-day and 7-day sales velocities, stock on hand and inbound, days of cover, lead time plus safety buffer, status, the rate used for sizing, the target, the order quantity with pack rounding, and the cost:

```
Merv 11 filter, 20x25x1        SKU FLT-2025
  Velocity      4.1/day (28d), 5.8/day (7d) — running hot
  On hand       38 units, none inbound
  Runs out      6.6 days of cover on the 5.8 rate (38 ÷ 5.8)
  Lead time     3 days (Ferguson) + 7-day buffer
  Status        ORDER NOW
  Sized on      4.1/day, the 28-day rate — the 7-day spike is one week old
  Target        258 units — 63 days (60 + 3 lead) × 4.1
  Order         240 units (258 − 38 on hand = 220, rounded up to 6 cases of 40)
  Cost          USD 888 at USD 3.70/unit
```